A spend figure of `"0"` from `GET /v1/organizations/spend_limits/effective` does not always mean the member spent nothing, because a temporarily unavailable reading is also reported as `"0"`. Parsers should expect fractions too: values are non-negative decimal strings in minor currency units with as many as three decimal places, such as `"12050.5"`, since metered usage is not rounded to whole cents. Both behaviors belong to `period_to_date_spend` in the Claude API's List Effective Spend Limits, supported only for Claude Enterprise organizations.